`httpx-aiohttp`, which may also be written `httpx_aiohttp`, is one of two dependencies whose pins get reviewed in a 0.x to 1.x upgrade of the `anthropic` Python SDK. The other is `anthropic` itself, in both manifests and lockfiles. If `httpx-aiohttp` is pinned only so that `DefaultAioHttpClient()` works, it is removed, since 1.x ships the aiohttp transport inside the SDK and the `aiohttp` extra installs only `aiohttp`.